A member's progress in a Claude Academy course is kept as one record, tied to that person and that course. The Claude API calls such a record an Academy Enrollment, and `GET /v1/organizations/academy/enrollments` lists these records for an organization's members. In the beta organization endpoints, the object type for one of them is `BetaAcademyEnrollment`.